**Passing `auto` untyped from Python, TypeScript or Ruby**

`auto`, the Claude Managed Agents policy for server evaluation of tool calls, keeps its JSON shape in Python, TypeScript and Ruby: a dict, an object literal or a hash respectively. In Python:

```python
toolset = {
    "type": "agent_toolset_20260401",
    "default_config": {"permission_policy": {"type": "auto"}},
    "configs": [
        {"name": "web_fetch", "enabled": False},
        {"name": "web_search", "enabled": False},
    ],
}
```

The Python and TypeScript SDKs type-check `{"type": "auto"}` only from the release that adds it. The wire API accepts the value on older releases too.